Every night, an online bookshop wants an agent to tidy the catalog's product descriptions, and the owner wants to keep an eye on how much each run consumes. The developer expects to find a timer and a spending cap built into the agent service.

With Claude Managed Agents on Amazon Bedrock (beta), both jobs are done elsewhere. Scheduled deployments are not available, so the nightly run comes from Amazon EventBridge Scheduler, an AWS service that can start sessions on a schedule.

Session budgets are not available on Amazon Bedrock either. In place of a budget, the bookshop's application tracks each session's `usage` field, spelled `Usage` in the C# and Go SDKs. The developer writes the code that reads this field for each nightly session and compares it with what the owner considers reasonable.